**What the scan-plugins pin check flags**

The pin check in the scan-plugins GitHub Action (anthropics/claude-plugins-community) flags an MCP server when its `command` is a package-manager runner (`npx`, `bunx`, `uvx` or `pipx`) and its package spec is floating. A floating spec is one of three things: a dist-tag such as `@latest`, a version range, or a bare unversioned name that isn't locally vendored. A bare name under a symlinked `node_modules` also counts as floating. The concern is that such a server launches registry-resolved code at session start, and the marketplace entry's pinned source SHA does not fix that code.